A startup founder rushed through the short setup last week, and now wonders why much of his configuration carries odd labels and whether he has to begin again to fix one part. He used the quick start path of the cold-start-interview skill in `legal-builder-hub`, a plugin in the anthropics/claude-for-legal repository. On that path the skill tells Claude to ask only for role and practice area(s) and to write the config with `[DEFAULT]` markers on everything else.

He has two ways forward. To go through the whole interview, or to re-do only one part, he runs one of these:

```
/legal-builder-hub:cold-start-interview --full
/legal-builder-hub:cold-start-interview --redo <section>
```

The skill's closing message for the quick path tells him that he can start browsing and installing right away and that sensible defaults cover the registry watchlist and update cadence.